Porting an application that relies on automatic fallback after a Claude refusal means translating the call path along with the rest of the code. The Anthropic SDK's refusal-fallback middleware, once registered, acts on requests sent through the beta messages path that end in `stop_reason: "refusal"`. PHP code reaches that path as `$client->beta->messages`. Java uses method calls, `client.beta().messages()`. Go and C# capitalize both parts, giving `client.Beta.Messages`. The remaining SDKs, Python among them, use lowercase `client.beta.messages`. In every language, a streamed request may come back refused with no second attempt.